"Build an agent that thinks across tool calls" is an example in the Claude Platform thinking documentation. It builds a small inventory agent with two behaviors: the agent reasons between tool calls, and it keeps its reasoning from one turn to the next. The example belongs to the material on thinking, the feature in which Claude reasons through a problem before it gives an answer.